A gym owner is planning an open day and would welcome suggestions for a new sign-up form and a fresh scannable code at the entrance. He does not want an assistant publishing either one before he has looked at the wording.

The Mojo — Pocket Capture connector for Claude separates suggesting from creating. Pocket Capture collects leads through QR codes, links and forms, and the connector can propose new capture forms and capture points. According to its Claude marketplace listing, it never creates anything on its own. A proposal lands in Pocket Capture as a draft, and the user reviews and approves it there. The listing states that "nothing goes live until you say so." For the gym owner, the sequence is to get a proposal, review the resulting draft in Pocket Capture, and approve it if it suits him. The tool list includes `create_draft`, `get_draft` and `list_drafts`.